The EU AI Act, as Anthropic's Enterprise AI Transformation Guide for Life Sciences describes it, classifies certain life sciences AI systems as "high-risk." The guide raises this for organizations operating in Europe or serving European patients. The classification triggers extensive requirements in five areas: risk management systems, data governance, technical documentation, human oversight, and robustness, accuracy and cybersecurity.